Before switching Messages API code over to a newer Claude model, a developer needs to know what will break and how behavior will shift. Claude can walk through the migration one step at a time, covering both of those concerns. The walkthrough comes from the `claude-api` Agent Skill, through its `migrate` subcommand:

```text
/claude-api migrate
```